**Reference notes: technical terms in the intervention background**

The clinical-trial-protocol skill of Anthropic's healthcare plugin (repository anthropics/healthcare) directs Claude to use different vocabulary in a protocol's Background depending on whether the study concerns a device or a drug.

**Device terms**

*FDA class.* The protocol specifies Class I, II or III with a rationale, and adds the product code when known.

*K-number, DEN-number, P-number.* Each identifier belongs to one pathway and is paired with a date. A 510(k) device lists its K-number and clearance date, a De Novo device its DEN-number and classification date, and a PMA (premarket approval) device its P-number and approval date. An investigational device carries the statement "Investigational device, IDE application submitted/pending".

*Predicate and substantial equivalence.* These apply on the 510(k) pathway. The protocol gives the predicate device's name, manufacturer, K-number and indications for use. It argues equivalence from similar intended use, similar technological characteristics (materials, design, energy source) and similar performance data, and it must justify that differences do not affect safety or effectiveness.

**Drug terms**

*Pharmacokinetics.* If known, the protocol reports absorption through bioavailability and Tmax, distribution through Vd and protein binding, metabolism through CYP enzymes and metabolites, and excretion through t1/2 and renal or hepatic elimination.

*Pharmacodynamics.* Also reported if known, this means dose-response, time course and target engagement.

*Preclinical efficacy.* The evidence comes from in vitro studies, animal models and dose-response work.

*Toxicology and NOAEL.* The safety account spans acute and chronic toxicity, carcinogenicity and genotoxicity, and reproductive toxicity. It includes the NOAEL, or no-observed-adverse-effect level.

*Human equivalent dose.* The nonclinical part ends with translation to humans, which consists of this dose calculation and the rationale for the starting dose.